**Claude for M365 with third-party platforms**

Claude for M365 is the set of Claude add-ins for Microsoft Office. An organization that uses Amazon Bedrock, Google Cloud Vertex AI, Microsoft Foundry, or an LLM gateway can deploy these add-ins without requiring an individual Claude account for each user. In such a deployment, the add-in connects through the organization's own infrastructure, sends prompts to the provider that the organization has chosen, and receives Claude's responses back from that provider. Microsoft Foundry was formerly named Azure AI Foundry.